Before a first call with an account, a seller can have a one-page summary or a complete plan in hand, laid out in the team's own format, with each fact linked to where it came from. The research behind it spans four places: the CRM, news, filings, and the web. Claude does this on request, and Anthropic's Claude for sales page calls the use case "Account briefs and plans."